**Q: If our Claude Code policy file on Windows becomes unreadable, could a user's own HKCU registry policy take over?**

No. Claude Code won't select the user-writable HKCU registry while an admin document is present above it, and an unreadable file still counts. A document is present in any of these cases:

- It sets a policy key to something other than `null`, including a value Claude Code can't read. Policy keys are all keys except `wslInheritsWindowsSettings` and `managedSourcesBehavior`.
- It's a managed settings file or `managed-settings.d` directory that exists but can't be read.
- It's an HKLM value too large to read.
- Outside WSL, it's an HKLM value that Windows denies access to.

Your scenario matches the second case, so HKCU stays unselected.